A gym chain's developer pastes the whole class timetable into every prompt so the member chatbot can answer questions about open spots. The numbers go stale as members sign up, and the bot can't reserve anything.

User-defined tools on the Claude API fit this case, since they call into application-specific logic: a database query, an HTTP call, a file write, or whatever else the tool does. They are the most common kind of tool and account for the vast majority of tool-use traffic.

These tools are client-executed, which gives the developer three jobs. He writes the schema, here one for looking up spots and one for making a reservation. He runs the code against the gym's own database when Claude asks for it in a `tool_use` block. He returns the results in a `tool_result` block on the next request.